Tomás, a bootcamp student, started the copilot-kit-ag-ui demo server from Anthropic's claude-quickstarts repository with a fake key, sent it a chat message, and got back an authorization error. He assumes his change broke something.

The demo's `verify` skill reads that result as a success. When the server runs with stub credentials such as `ANTHROPIC_API_KEY=sk-ant-test`, a POST with an AG-UI body (the JSON describing the run) to this route reaches the AG-UI adapter and then fails with a 401 from Anthropic:

```
POST :8799/api/copilotkit/agent/financial-assistant/run
```

The 401 arrives in the `RUN_ERROR` event of the SSE (server-sent events) stream. Because the rejection comes from Anthropic, the request must have passed through the route, the adapter and the SDK. The skill states that this 401 "proves the full route-to-SDK path," so Tomás's wiring is intact.